# Decision guide: what happened to the credential in a Claude Code authentication error?

Claude Code's authentication messages differ in whether a credential was missing, blocked, rejected, replaced, or withheld. Match the message to decide where to look.

**No credential existed.** `Could not resolve authentication method` means the session arrived at the API client with nothing to authenticate with. When an interactive, `-p`, or Agent SDK run showed `Not logged in` and this string is in the debug log, follow the "Not logged in" fixes.

**A key was rejected or blocked.** `Invalid API key · Fix external API key` covers both. The API may have rejected a key from `ANTHROPIC_API_KEY` or from an `apiKeyHelper` script, which is a configured command that supplies the key. Alternatively, Claude Code blocked a key from `ANTHROPIC_API_KEY` locally. A trailing description identifies the second case, for example `Invalid X-Api-Key header value from ANTHROPIC_API_KEY: it contains a line break at character 41 (120 characters on 2 lines).` That key held a character HTTP headers can't carry, and the API never saw it.

**A placeholder was sent.** `Your apiKeyHelper script is failing` means the helper returned no key, so the API received a placeholder credential and answered `401`. A terminal panel says whether the command errored or timed out, printed nothing to stdout, or printed something other than the key.

**The claude.ai login was withheld.** Three messages mean Claude Code refused the request:

- `Your organization's settings need an update`: ask your administrator to fix the API key helper configuration.
- `Couldn't load your organization's settings`: check your connection and restart, then tell your administrator if it returns.
- `Restart Claude Code to finish signing in`: restart Claude Code.